**Adding the BigQuery connector to Claude Tag**

The BigQuery connector is added to Claude Tag from the admin settings:

1. Go to **Organization settings > Claude Tag > Claude's connectors**.
2. Click **Add** and select **BigQuery**.
3. Paste the whole JSON key file from Google Cloud Console into **Claude's service account key (JSON)**.
4. Click **Connect** to save the connector.

The first credential added for a service from this tab is on in every workspace and channel as soon as it is saved, so consider its reach before step 4.